**Members' computers and SSH settings in HIPAA organizations**

**Members' computers** and **SSH** share a page, **Organization settings > Claude Science**. After setting up Claude Science, an Owner of a HIPAA organization turns on **Members' computers** and accepts the notice. SSH depends on that setting too, even for shell commands. The Owner then decides whether to allow **SSH**, where shell commands run with no sandbox. It starts off, unless it's already on for the standalone Claude Science app. Protected health information (PHI) must stay out of Claude Science, which is not HIPAA eligible.